A practice bar essay should cover only a subject that the student's exam actually tests. Within that boundary, the topic can come from the areas where the student is weak, or the student can pick it. Claude is given this rule for choosing essay subjects by `/law-student:bar-prep-questions`, a skill in the law-student plugin that Anthropic publishes in its claude-for-legal repository on GitHub.